**Briefing: where @quickdesign/cli started, where it is headed, and its license**

*What it is.* @quickdesign/cli is an npm package that gives QuickDesign a command-line interface. It generates AI images and videos, creates ads and queries a competitor ad library, and it is meant for Claude Code agents as well as people. It requires Node.js ≥ 18.17.

*License.* The README states that the package is under the MIT license.

*Starting point.* According to the project's own roadmap, v0.1 is complete, and it consisted of four items. The first was authentication, handled by browser OAuth with token fallbacks. The second and third were the `spy` and `image` commands. The fourth was a Claude Code skill, which the README describes as a `SKILL.md` file with per-domain reference docs that lets Claude Code call `quickdesign …` on the user's behalf. The README's development instructions show `spy` in use:

```bash
quickdesign spy brands --search anything --limit 3 --human
```

Here `--human` asks for pretty-printed output; the CLI otherwise writes JSON to stdout.

*Furthest milestone.* The last entry on the roadmap is v1.0, and it has no completion mark. Three things are planned for it: plugins, opt-in telemetry and a Homebrew tap. The roadmap attaches no date to this version and gives no further detail on the three items.

*Where the README is mirrored.* A copy appears as `quickdesign/README.md` in the GitHub repository anthropics/claude-plugins-community. That repository carries a warning that it is deprecated and will be archived and then deleted, and it directs users to claude.ai/plugins.